**The result journal and idempotent fan-out**

The result journal gives Anthropic's Python orchestration mode example (parallel subagents on the Claude API) an idempotent fan-out. It is a local JSON file of completed subagent results, consulted before any subagent is dispatched. After an interruption, rerunning the program recomputes only the subtasks that never completed. Its deduplication works across runs and not inside a single fan-out wave, so it offers no protection against two identical prompts queued together. Removing the file, whose location is held in `JOURNAL_PATH`, discards the recorded results and starts fresh.